**Q: GovTribe plugin for Claude: it's five skills, right? Names?**

Yes, the GovTribe plugin includes five skills:

- `govtribe-capture-workflows` assesses government contracting opportunities and pursuit decisions.
- `govtribe-deep-dive` gives an evidence-backed deep dive on one government contracting (GovCon) record, agency, vendor, program or jurisdiction.
- `govtribe-market-intelligence` covers market sizing, buyer or vendor analysis, forecasts, recompetes and recurring intelligence.
- `govtribe-pricing-data` covers labor rates, line items, staffing, pricing models and price-to-win evidence.
- `govtribe-proposal-workflows` turns solicitations and amendments into compliance checklists, requirement matrices, annotated outlines, proposal workbooks and draft responses.

All five appear under "What's included" on GovTribe's page in the Claude marketplace on claude.com.